**Q: What does the Modal webhook in Anthropic's self-hosted sandbox quickstart check before it starts pulling work?**

The demo at `managed-agents/self-hosted-sandboxes/modal` in Anthropic's claude-quickstarts repository runs managed-agent sessions in Modal Sandboxes. Its webhook app, `modal_sandbox_webhook.py`, receives Anthropic's `session.status_run_started` event and applies three gates. It accepts POST requests only, it caps the request body at 1 MiB, and it checks the delivery's signature, which it verifies with `client.beta.webhooks.unwrap()`.

After those checks, the SDK poller drains the self-hosted environment's work queue, the queue of sessions waiting to be claimed and run:

```python
client.beta.environments.work.poller(drain=True, auto_stop=False)
```

The app then starts a Modal Sandbox for each session it claims.